**Q: I've started writing tool schemas so my lead agent can spawn helpers and message them. Which ones does Claude Managed Agents expect me to define?**

None, so you can drop those schemas. In Claude Managed Agents (beta `managed-agents-2026-04-01`), the `multiagent` block on the orchestrator agent is what enables delegation. With that block present, the server automatically gives the orchestrator three tools: `create_agent`, `send_to_agent` and `list_agents`. Workers, the agents it delegates to, receive `send_to_parent` in the same way. You never define any of these four tools yourself. The orchestrator also needs no tools of its own. In the Claude Cookbook orchestrator-pattern example (July 2, 2026), it has only a `multiagent` block listing the worker, while the worker holds `web_search` and `web_fetch`.